**Authenticating Update Deployment on Google Cloud**

*What goes in the Authorization header for a Managed Agents deployment update on Google Cloud?*

A Google access token from application default credentials. On Google Cloud (Anthropic managed), a request to the beta Update Deployment endpoint (`/v1/deployments/{deployment_id}`, reached through `claude.googleapis.com`) still uses a bearer header, but the token comes from `gcloud`:

```bash
-H "Authorization: Bearer $(gcloud auth application-default print-access-token)"
```

The shell runs `gcloud auth application-default print-access-token` and inserts the printed token after `Bearer`; keep the double quotes so that the substitution happens. The direct Claude API puts `$ANTHROPIC_API_KEY` in that position, and Claude Platform on AWS signs the request with SigV4 instead.